**I'm starting a brand-new app on Amazon Bedrock with Claude, and the tutorial I found uses something called "mantle." Is that the only way in?**

It isn't. Amazon Bedrock gives your code two endpoints for reaching Claude, meaning two web addresses that it can send requests to. One is named bedrock-mantle and the other is named bedrock-runtime.

Since your app is new, look at bedrock-runtime first, for two reasons. AWS recommends bedrock-runtime for most new apps, and some Claude models are available only through that endpoint. The bedrock-mantle endpoint also reaches Claude, and it's the one Anthropic's setup tutorial for Claude in Amazon Bedrock uses to get a first reply from Python.